Captions in a photo-sharing app must be short and must end at a separator line. The app's old Claude call handled both with two arguments, and the developer needs to know what happens to them now that 1.x of the `anthropic` Python SDK has removed `client.completions.create()`.

In the replacement, `client.messages.create()`, one argument is renamed and the other is kept. The length cap `max_tokens_to_sample=` becomes `max_tokens=`, while `stop_sequences=` carries over unchanged.

```python
# Before
completion = client.completions.create(
    model="claude-2.1",
    max_tokens_to_sample=60,
    stop_sequences=["---"],
    prompt=f"{HUMAN_PROMPT} Caption a beach sunset.{AI_PROMPT}",
)

# After
message = client.messages.create(
    model="claude-opus-5-6",
    max_tokens=60,
    stop_sequences=["---"],
    messages=[{"role": "user", "content": "Caption a beach sunset."}],
)
```

If the old call also passed `temperature`, `top_p` or `top_k`, those cannot be copied across as arguments: `messages.create()` in 1.x raises a `TypeError` for them.